**Code review: continuing a partial answer after a refusal (Claude API, Python)**

The change under review retries refused Messages API requests using fallback credit, the beta feature whose token discounts a retry on another model. Here `send` is the project's wrapper around `client.beta.messages.create`, passing the token and the `fallback-credit-2026-07-01` beta. The submitted lines were:

```python
token = details.fallback_credit_token
messages = [*messages, {"role": "assistant", "content": response.content}]
response = send("claude-opus-4-8", messages, token)
```

**Comment 1: check the flag.** Appending the refused content is meant for refusals where `stop_details.fallback_has_prefill_claim` is `true`. In that case a single assistant message at the end of `messages` lets the fallback model carry on from that point, and server tools that have already run are not executed again.

**Comment 2: clean the content.** Tool calls without a result must be dropped first, and trailing whitespace trimmed afterwards.

Suggested replacement:

```python
def continuation(content: list[BetaContentBlock]) -> BetaMessageParam:
    blocks = [block for block in content if block.type != "tool_use"]
    if blocks and blocks[-1].type == "text":
        blocks[-1] = blocks[-1].model_copy(update={"text": blocks[-1].text.rstrip()})
    return {"role": "assistant", "content": blocks}


details = response.stop_details
if details and details.type == "refusal":
    token = details.fallback_credit_token
    if details.fallback_has_prefill_claim:
        messages = [*messages, continuation(response.content)]
    response = send("claude-opus-4-8", messages, token)
```

**Comment 3: the approach itself is sound.** Wanting the second model to continue an answer is one of the cases fallback credit is designed for, along with hand-written retries and long cached prompts or conversations.

**Comment 4: tokens are not guaranteed.** Certain refusals include none, and retrying without one may rerun server tools and charge for them again.